# Honesty and gaps in grant and RFP drafting

Anthropic's Small Business plugin includes a skill called grant-rfp-writer, and its drafting reference sets a rule it calls the honesty line: "Never fabricate past performance, staff credentials, program outcomes, financials, or partnerships." On a federal application, the reference explains, this goes beyond style. The certification page states that the submission is true and complete, and false statements carry consequences under the False Claims Act. One invented sentence is enough to create that legal exposure.

The failure to expect, according to the reference, is small rather than a bold lie. A proposal says "Served over 500 students annually" when the real figure is 380. A staff bio says "certified" after the certification lapsed. A partnership is listed before the partner agreed, a past contract is described at a slightly larger scope than it had, or an outcome percentage appears that nobody can source. Each of these is checkable, and several get checked.

The skill's alternative to invention is the gap marker, a visible note placed in the draft wherever a number, reference or credential is missing. Claude is instructed to mark the gap and ask. In the reference's sample the note begins `[NEEDS RAY]`, naming the person who holds the answer. A good marker names who can answer, states exactly what is needed, and explains why the placeholder is not good enough.

The reference reasons that a gap the owner fills in five minutes beats an invented figure that survives into three future proposals because it was already written down and looked authoritative. Markers must never ship: the pre-submission check greps (text-searches) for every marker and blocks on any that remain.

The plugin does not provide legal advice, and the owner should review all outputs before use.